A small accounting-software team runs self-hosted Claude Managed Agents with Docker Compose for its invoice-matching feature. Having restored a database backup, the developer needs the old release's API reachable to fix outdated records, but doesn't want the sandboxes to come up yet.

Naming a single service in the Compose command does that. It starts only the server:

```bash
docker compose up --build -d cma-server
```

If the stack uses `docker-compose.scale.yml`, the load balancer should start too, and adding `lb` to the end of the command includes it:

```bash
docker compose up --build -d cma-server lb
```

The rest of the stack stays down until the records are corrected and any needed `/workspace` files are copied. These names apply to an old release of 0.16.0 or later; an earlier release uses its own earlier service and command names.